**`--output-format stream-json --verbose` for non-interactive goals**

Adding `--output-format stream-json --verbose` to a `claude -p` run makes Claude Code emit each message while a `/goal` loop is running. `/goal` keeps Claude working across turns until a completion condition resolves. Without those flags, the default text output prints Claude's final response when the loop ends, which can make a goal with many turns look stuck.

```bash
claude -p "/goal CHANGELOG.md has an entry for every PR merged this week" --permission-mode auto --output-format stream-json --verbose
```